**What happens to pending tool calls if I send `user.interrupt`, or remove a tool mid-session?**

In a Claude Managed Agents session with async tools, the server can close them before you answer. It closes a script's open calls when it ends that script, such as at a `user.interrupt`, which ends all scripts on the threads it reaches, or when the agent ends the script.

Removing a tool works a little differently. If you remove a waiting call's tool from the primary thread's agent, the server closes that call, and the script continues.

Either way, the server writes an error result for the call. For a custom tool, that is a `user.custom_tool_result` that you didn't send. An answer that you send afterward is ignored.